**Q: I've got `list: ["item1", "item2", "item3"]` in my plugin's `.claude/plugin-name.local.md`. Sometimes I only need to know whether an item is in there, and other times I need to loop over all of them. What should I do in bash?**

A: The plugin-settings parsing reference in the plugin-dev toolkit for Claude Code offers one technique for each need. `$FRONTMATTER` is the YAML between the file's `---` markers. A substring test on the raw text covers simple checks only:

```bash
LIST=$(echo "$FRONTMATTER" | grep '^list:' | sed 's/list: *//')
if [[ "$LIST" == *"item1"* ]]; then
  # List contains item1
fi
```

For proper list handling, convert the list to a JSON array with `yq` and iterate with `jq`. This requires yq to be installed (`brew install yq`).

```bash
LIST=$(echo "$FRONTMATTER" | yq -o json '.list' 2>/dev/null)

echo "$LIST" | jq -r '.[]' | while read -r item; do
  echo "Processing: $item"
done
```